**Q: I know reading a session thread's events is in beta, but I can't remember the beta flag or which API version date goes with it. What should I put?**

For List Session Thread Events, the beta Managed Agents endpoint at `GET /v1/sessions/{session_id}/threads/{thread_id}/events`, Anthropic's example requests pair these two headers:

```
anthropic-version: 2026-10-21
anthropic-beta: managed-agents-2026-04-01
```

Note that the dates differ: the version header carries `2026-10-21`, while the beta name ends in `2026-04-01`. The same pair appears whether the request goes to the Claude API at `api.anthropic.com`, to Claude Platform on AWS, or to Google Cloud (Anthropic managed). Both headers are listed as optional for the endpoint, yet every example includes them.